**An enterprise customer wants its whole staff connected to our MCP server in Claude without each person clicking through a consent screen. What feature covers this?**

Look at Enterprise Managed Auth. It is how a remote MCP server supports auto-connect, which means an organization connects its users without the interactive OAuth consent step. In place of that step, your side accepts an identity assertion, which may come from the customer's identity provider or from Claude. Your authorization server has to support this. It differs from the usual enterprise arrangement, where customers connect through the same OAuth application as everyone else unless your listing asks for credentials at connection time.